An essay-grading service gets scores back in a strict JSON format, so the developer removed all defensive code around the parser. After adding a field that asks Claude to spell out its own reasoning for each grade, the parser began throwing exceptions on some essays.

Structured outputs on the Claude API constrain a response to a schema, but a refusal takes precedence over the schema, so refused output might not match it. The stop reason has to be checked before parsing:

```python
if message["stop_reason"] == "refusal":
    flag_for_review(message["stop_details"])
else:
    grade = parse_grade(message["content"])
```

The new field is a likely cause, because a schema field that asks for Claude's reasoning can lead to a refusal for reasoning extraction. A `reasoning_extraction` refusal can't be taken to a fallback model; the declined turn has to be removed or rephrased, or the history cleared.